**Five misconceptions about Claude's advisor tool**

In this beta Messages API feature (tool type `advisor_20260301`), an executor model does the task and consults a more capable advisor model along the way.

**"It cannot be used in batches."** Batch processing is supported, and every item comes back with its own `usage.iterations` breakdown.

**"Token counting covers the advisor."** The count includes only the executor's first-iteration input. A rough advisor figure takes a second count with `model` set to the advisor model and identical messages, through `client.beta.messages.countTokens()` in TypeScript, `ant beta:messages count-tokens` on the CLI, or `POST /v1/messages/count_tokens` with curl.

**"An advisor block with no result means the call failed."** A `server_tool_use` block lacking a result, together with `stop_reason: "pause_turn"`, marks a dangling call. This stop reason appears when no client `tool_use` block awaits a result in the same turn, and the advisor runs on resumption.

**"The executor should get sign-off before saving."** Anthropic's suggested timing block for coding prompts asks for the reverse: write, save or commit first, since the session could end while the advisor is working. It wants at least one call before committing to an approach and one before declaring done on tasks beyond a few steps. Short reactive tasks can skip repeat calls, as the first call contributes the most.

**"Passing tests overrule the advice."** The suggested advice-handling block says a passing self-test shows only that the test does not check what the advice checks. The executor weighs advice seriously and departs from it when a step fails empirically or primary-source evidence contradicts a specific claim. Where its retrieved data and the advisor disagree, it raises the conflict in a reconcile call rather than switching without comment.